**Q: I assumed Claude Code's memory syncs to my Claude account and gets disabled under HIPAA. True?**

Neither part is true for a Claude Enterprise organization with the HIPAA configuration applied. That configuration is the organization setting that brings Claude Code (local mode) and Cowork (local mode), meaning sessions on a member's own computer, under the Business Associate Agreement (BAA) with Anthropic.

Auto memory in Claude Code and project memory in Cowork both stay available, and the BAA covers both, so members can use them with protected health information (PHI). The memory isn't synced to the member's account. It is kept on the member's computer and remains there until someone deletes it.